# Briefing: How the On-Call Kit Earns Trust Before Going Live

**Subject.** Anthropic's On-Call Kit puts Claude in a team's Slack incident channel to diagnose alerts. Several mechanisms let the team inspect and test its work first.

**Playbooks come from the team's record.** Nobody writes them from scratch. Setup mines past incidents, meaning alert threads, pager history and postmortems, and turns what the team actually did into draft playbooks. Reviewing and correcting the drafts is the team's job.

**Claims show their support.** Every mined playbook claim has a *provenance tag* stating how many incidents stand behind it. A reviewer who sees `(seen 2×, unverified)` knows the claim rests on two incidents and has not been verified.

**Some history is withheld.** A *holdout* is a past incident kept out of drafting on purpose. In the Validate phase the held-back incidents are replayed as unseen tests and the answers are graded. The gate requires at least 70 percent to pass and zero harmful answers.

**Live work starts in the shadows.** During the *shadow period*, humans handle incidents exactly as before while Claude's diagnoses go to a review channel. Going live waits until the answers prove reliable.

**Standing tasks stay visible.** A *routine* is a task Claude runs in the Slack channel on a schedule or trigger; "watch #ci-alerts" and "post the handoff Monday 9am" are examples. A person creates one by pasting or saying the request in the channel, and any channel member can list routines or disable them. The kit keeps the list on a *canvas*, the document Slack attaches to a channel, which may also hold the optional weather status report.